**Agent Proxy and the GitLab token in Claude Tag**

Agent Proxy is the component that supplies the credential for the Claude Tag GitLab connector. It injects the connector's token on every API request that Claude makes to the organization's GitLab host. The injection takes place at the network boundary, outside the sandbox. The token it adds authenticates GitLab API requests and does not authenticate git.